**Requesting a higher spend limit from the Claude Code terminal**

People who use Claude Code through the Claude apps gateway may find their spend limit too low for their work. They can ask the gateway's admin for a larger one without leaving the terminal. The January 6, 2027 release, Claude Code 2.1.361, introduced this request as a slash command, `/usage-credits`.